"I keep copying fragments from forum posts, and I still don't understand how the pieces connect." That complaint comes from a data analyst at a wedding-venue booking site who has been handed a new project: drafting replies to couples' inquiries with Claude. Her browser holds thirty tabs, and none of them says what to learn first.

An ordered path is what she lacks, and Anthropic's courses supply one. Found at https://academy.claude.com/courses, they are step-by-step lessons on building with Claude, so a learner moves through the material in sequence.

She closes the tabs, goes to the course list on academy.claude.com, and works through the lessons one step after another. When a lesson uses a word she doesn't know, the Claude Platform glossary at https://platform.claude.com/docs/en/about-claude/glossary covers key terms for working with Claude and language models.